After two companies merged their fitness coaching apps, the backend held credentials for two separate, unlinked Claude API organizations and picked either one for each message. That caused no trouble for the model's earlier reasoning on Claude Opus 5.5. On Claude Opus 5.6, the reasoning goes missing whenever a chat hops between the two.

Thinking blocks hold the model's reasoning from earlier turns. Claude Opus 5.5's blocks aren't tied to an account. Claude Opus 5.6's blocks work only in the account that produced them or a linked one, and the API drops them elsewhere. On the Claude API, an account means an organization. This difference can affect an application even when the API returns no error.

The developer should record which organization began each chat and continue the conversation where it started, choosing between organizations only when a new chat opens.